A field technician's connection drops halfway through a long exchange with an AI assistant, and when it returns she has to explain everything again. Her manager wants to understand the underlying design problem. Accenture, writing in Anthropic's 2026 State of AI Agents report, calls this problem resilience and names it as the technical challenge for conversational AI. Traditional stateless systems, Accenture explains, are optimized for scalability but lose context when disrupted. AI interactions instead need to tolerate interruptions while maintaining continuity. Accenture lists three kinds of interruption: network glitches, user breaks and system restarts. The standard it sets is human conversation, which naturally resumes after a disruption. Measured that way, the technician's assistant should pick up where the exchange stopped, with the earlier context intact.